**Worked example: one quote request through Claude tool use in Python**

Suppose a customer of the car insurance chatbot in Anthropic's customer support guide has supplied the vehicle's make, model, year and mileage and the driver's age, and the response from `claude-opus-5-6` ends in a request for the `get_quote` tool. The code below follows that turn inside `process_user_input`, a method of the Python `ChatBot` class, where `response_message` is the API response and `session_state.messages` is the history.

The application inspects the final content block. A type of `tool_use` marks a tool call, and the block carries the function's `name`, its arguments in `input`, and an `id`.

```python
if response_message.content[-1].type == "tool_use":
    tool_use = response_message.content[-1]
    result = self.handle_tool_use(tool_use.name, tool_use.input)

    self.session_state.messages.append(
        {"role": "assistant", "content": response_message.content}
    )
    self.session_state.messages.append(
        {
            "role": "user",
            "content": [
                {
                    "type": "tool_result",
                    "tool_use_id": tool_use.id,
                    "content": f"{result}",
                }
            ],
        }
    )
    follow_up_response = self.generate_message(
        messages=self.session_state.messages, max_tokens=2048
    )
```

`handle_tool_use` chooses a function by tool name. For `get_quote` it runs `get_quote(**func_params)` and formats the outcome with `f"Quote generated: ${premium:.2f} per month"`. The guide's `get_quote` is a placeholder that pauses for one second and returns 100 (a monthly premium in USD), so `result` here is "Quote generated: $100.00 per month". A production version could fetch the figure from a database or an HTTP endpoint.

Two messages join the history in order: Claude's complete response under the `assistant` role, then a `user` message holding the `tool_result`, labeled with the tool call's `id`. `generate_message`, the wrapper around `messages.create`, sends the extended history with unchanged model, system prompt and tools. The text of that second response is saved as an assistant message and returned to the caller.